`read:org_audit` on an Enterprise Admin API key that reaches all linked organizations allows reads across the organizations held by one Claude Enterprise parent. Such a key can read the Compliance API of every linked organization. It can also read the Plugins API of any linked organization that has access to that API. A new key with this scope, by contrast, reaches only the organization it is created in.